For an internal help-desk bot that resets settings in web admin panels, an engineer keeps a table of the Claude Platform features in use and each one's status. He fills the HIPAA column by a shortcut: send a test request, and mark the feature covered if the request goes through.

That shortcut gives the wrong answer for the browser use tool, the `browser_toolset_20260801` entry that lets Claude act on webpages in a browser the application runs. The tool is not HIPAA eligible and is not covered under HIPAA readiness. Requests that include it are nevertheless not blocked, so a normal response says nothing about coverage.

The correct table entry is "Not eligible". Its zero data retention status is a separate matter: there the tool is eligible, with restrictions that apply to Covered Models.